Premium users of a meal-kit supplier's menu planner can press a "think harder" button that hands the chat to Claude Fable 5.2. The developer needs to know whether the reasoning done so far comes along.

That depends on which model the chat started on. When a conversation switches to Claude Fable 5.2 or Claude Mythos 5.2 from most models, the reasoning in its thinking blocks is kept. A switch between Claude Fable 5.2 and Claude Mythos 5.2 keeps it as well. There are two named exceptions: a switch from Claude Opus 5.6 or from Claude Sonnet 5.6 drops the reasoning.

The planner's everyday model is Claude Sonnet 5.6, so pressing the button means Claude Fable 5.2 continues without that earlier reasoning. A chat that began on Claude Fable 5.1 would have kept it.